**The `context_windows[]` filter in Get Cost By Dimension**

`context_windows[]` filters the Claude API's beta endpoint `GET /v1/organizations/analytics/cost` to specific context-window pricing tiers. Two tiers can be named, `0-200k` and `200k-1M`. A companion dimension, `group_by[]=context_window`, breaks cost out into per-tier values within the response.

```
GET /v1/organizations/analytics/cost?starting_at=2026-03-01T00:00:00Z&context_windows[]=200k-1M
```